`system`, `user`, `assistant`, `tool_call` and `tool_result` are the five values allowed for `role` in an eval trace from the `/claude-api build-eval` workflow. A trace, saved as `traces/<id>_rep<k>.json` for one case and repetition of a Claude app, is a JSON list of turns shaped `{role, content, thinking?, name?, attachments?}`, where `?` marks an optional key.

```json
[
  {"role": "system", "content": "You are a helpful trading assistant."},
  {"role": "user", "content": "What's AAPL trading at?"}
]
```